**Money Forward's Public API Initiative**

The Public API Initiative at Money Forward saw API endpoint implementation time drop from 2 days to 5 hours, a change that Anthropic's case study describes as a 70% reduction. Claude Code generated approximately 80% of the implementation code. Developers shifted from writing code to directing it, which meant planning architecture, reviewing output and making the judgment calls that matter.